**Adding one async tool to a working Claude agent**

*Our agent on the Claude Messages API has run ordinary tools for months. The next ticket adds an async tool. Can we just put it in the list?*

Not without changing the loop. The basic hand-written pattern keeps going while `stop_reason` is `tool_use` and returns on the first response with any other value. An async tool breaks that assumption, because its call can still be running when such a response arrives, even one marked `end_turn`. The loop would exit with the result unsent.

The SDK tool runner, the helper that executes tools for you, doesn't support async tools either. Plan for a loop built specifically for async tools, one that sends a call's result when it's ready.